`sent_by_user_id` names the user behind a particular user message in a Compliance API remote (cloud) session transcript, a Claude Enterprise feature. It is filled in only under two conditions: the session is agent-owned, and the message can be attributed to a sender. In every other case the value is `null`, and that includes all messages whose `role` is `assistant`.